**Q: Claude Cowork: what does it do, and who is it for?**

Claude Cowork gives Claude access to a user's local files and lets it complete tasks autonomously. Anthropic describes it as offering "Agentic capabilities for non-technical knowledge work," meaning Claude carries out tasks for people whose work is not technical. Jamf, a company that manages and secures Apple devices, offers one example. In Anthropic's customer Q&A with Jamf, software engineer Nick Benyo said people across the organization were using Cowork for data blending, analysis and dashboard building, and that engineers were not the ones driving the broadest adoption.